Dele supports the laptops of a forty-person design agency, and he is tired of finding access tokens and keys pasted into settings files by staff who wanted Claude to reach their work systems. He wants those secrets held somewhere other than each person's machine. Idira Secure AI Agents, the Palo Alto Networks plugin listed in the Claude marketplace as "Secure AI Agents," addresses this by moving the job to Idira. Claude reaches MCP servers and databases through the Idira Identity Broker, and Idira handles sign-in and holds the credentials. The listing names three kinds: PAT, OAuth and API key. Because Idira keeps them, the listing says, "nothing sensitive sits in Claude's configuration or on a user's laptop." That statement is the listing's own claim, and it covers both places where Dele has been finding secrets.